A retail chain's developer sees Claude in a store-operations Slack channel using a configuration that nobody set on that channel, and wants to know where else it could come from.

Settings in the Claude Tag API (beta, Claude Enterprise organizations only) exist at three levels, also called Claude Tag scopes. From nearest to broadest they are:

1. The channel
2. The channel's workspace
3. The organization's Slack defaults

For a setting such as `model`, the nearest level's value applies, so the developer checks in that order: the workspace next, and then the Slack defaults, which an organization owner manages in claude.ai.

Two kinds of channel can have one more level: a code channel, which is started from another channel, and a channel shared across an Enterprise Grid. For those, the three levels may not explain everything.